**Q: MCP is only a standard for hooking agents up to tools, so it isn't really a security concern in itself, correct?**

That's mistaken, according to Anthropic's Zero Trust for AI agents guide. The Model Context Protocol (MCP) does standardize how agents connect to resources, and the guide treats it as part of tool access, the capability that lets agents interact with APIs, databases, file systems and external services. The guide also names it as a point of risk: it warns that a compromised MCP stack can lead to data theft, malicious code execution and sabotage.